With the identity server's public-key file open in one window, the developer of a sawmill's timber-grading report writer hesitates over how much of it to paste into Claude Platform.

The sawmill uses Workload Identity Federation, which trades a signed JWT for a short-lived Claude API token, and it is registering the issuer in `inline` mode, where the keys are supplied directly. The file is a JWKS document: a wrapper object containing a `keys` array of JWK objects. Copy the array, and leave the wrapper behind:

```json
{ "type": "inline", "keys": [...] }
```

Anthropic makes no outbound request for this issuer, and `issuer_url` serves only for comparison with the JWT's `iss` claim. The pasted keys never refresh automatically. Each time the identity provider rotates its signing keys, the developer must update the issuer configuration, or every exchange fails signature verification.